A linked organization can lack access to Enterprise Frontier Safeguards (beta, Claude Platform) even though it processes no protected health information (PHI). Answering the PHI question in the Verification Portal is the next step, though companies with both a Business Associate Agreement (BAA) and Legacy Zero Data Retention should review the BAA guidance beforehand. Reach the question by clicking **Change** at the end of the portal's **Enterprise Frontier Safeguards** page, and turn to the account team if either one doesn't appear.